Time tracking in ClickUp is reachable from Claude through five tools. Two of them retrieve entries: `clickup_get_task_time_entries` and `clickup_get_current_time_entry`. Another pair, `clickup_start_time_tracking` and `clickup_stop_time_tracking`, begins and ends tracking, and the fifth, `clickup_add_time_entry`, adds an entry. The set comes with the ClickUp connector, whose listing appears in the Claude marketplace on claude.com.